Writing to a person he has never met, an enterprise seller can't tell how to pitch his message. He wants the tone and angle to suit who the recipient is, not only what their company did last week.

The Common Room plugin's compose-outreach skill uses Spark for this. Spark is one of the sources of research in Common Room, alongside RoomieAI. When a Spark summary is available, the skill has Claude read the contact's `sparkSummary` field for three things: persona, background and influence signals. Claude then uses them to set the tone and angle of the outreach.

This is the third of the skill's seven steps, so it comes after the lookup and any web search and before Claude picks hooks and writes drafts. The step is conditional and applies only if Spark is available for that contact.